An analyst at an education technology company has been told to find out what a rival is planning, and so far he has only read its home page. The competitive-brief skill in the product-management plugin from Anthropic's anthropics/knowledge-work-plugins repository gives Claude a wider list of places to look by web search.

The list covers product pages and feature lists; pricing pages and packaging; recent product launches, blog posts and changelogs; press coverage and analyst reports; customer reviews and ratings on G2, Capterra and TrustRadius; job postings; and social media and community discussions. Job postings bear on his question directly, since the skill includes them as a signal of strategic direction.

This search is part of the research step, the second of the skill's four steps. He starts it by running `/competitive-brief` with the rival's name and answering the scoping questions.